**Our deploy pipeline rejects any Claude model ID with no date in it, on the theory that undated means floating. It's now blocking `claude-opus-4-8`. Is the rule right?**

The rule is outdated for this model. From the Claude 4.6 generation onward, the dateless ID is the canonical ID of the release and maps to a single, fixed snapshot. `claude-opus-4-8` is therefore already pinned to Claude Opus 4.8, and the underlying model stays constant for the lifetime of that ID.

Your check still makes sense for the Claude 4.5 models on the Claude API. There, a short name such as `claude-haiku-4-5` is an alias pointing to the most recent dated snapshot for its minor version. Keep the rule for those aliases and let 4.6-and-later IDs pass.